# Troubleshooting: a project's cloud thread is missing a skill, variable, or network access

These entries apply to cloud threads, the cloud sessions that Claude starts for tasks in a Claude Code project. Projects are in public beta on Pro, Max, Ultra, Team, and Enterprise plans.

**A skill, agent, or command committed under `.claude/` isn't available.**
Cloud threads normally load these from every project repository, so check the known exceptions:

- The thread started before October 1, 2026. Ask Claude to start a new one.
- The thread started before December 8, 2026, and a repository's name begins with a dot. The names `.github` and `.permissions` don't trigger this. A new thread is again the fix.
- The thread runs in a self-hosted environment. Repository skills, agents, and commands aren't loaded there, so add them to the runner image.

**A shell command can't see a variable defined in `env` in `.claude/settings.json`.**
Cloud threads don't apply that setting. Define the variable in the cloud environment, which is the configuration that each new cloud thread starts in and that you select in **Project settings > Environment**.

**The thread can't reach an internal API or a private package registry.**
Change the cloud environment rather than the project. Its network access setting governs the domains that threads can reach, and its setup script installs software before Claude starts.

**A request needs a token that normally lives on your machine.**
This is also an environment change. Network secrets, which the environment adds to a thread's requests, are configured there alongside network access and setup scripts.